Which control turns MCP-delivered skills on or off in Claude Code depends on the kind of server. For claude.ai connectors, an organization's Owner opens Organization settings > Connectors at https://claude.ai/admin-settings/connectors and uses the **Skills over MCP** switch. For all other MCP servers, the organization deploys a `true` or `false` value in managed settings, under the key `disableDirectMcpSkills`, which has no effect on connectors.